**`not installable` with an `:amd64` or `:arm64` suffix**

`not installable`, appearing on every missing dependency together with an `:amd64` or `:arm64` suffix, tells you that the downloaded Claude Desktop `.deb` (Linux beta) is for a different architecture than your machine's. It comes as part of apt's unmet dependencies report. Find the machine's architecture and download the matching `.deb`:

```bash
dpkg --print-architecture
```

Installing from Anthropic's apt repository also fixes it, because that route selects the package for your architecture.